On a first run against a fitness-tracker codebase, Haruto sees a large review request spawn many helpers he never asked for, while "thanks, that helps" gets a plain reply. He suspects a bug.

Both outcomes are expected in Anthropic's Python orchestration mode example for the Claude API. Orchestration mode is a session-level switch, announced through mid-conversation system messages on models and platforms that support them. While it is on, expect `claude-opus-5-6` to scout with a few bash commands, call the example's Workflow tool (which runs subtasks as parallel subagents) without being prompted, and synthesize the subagent reports into one final answer. Trivial or conversational requests stay solo, because the mode reminder instructs that.

Haruto should keep two warnings in mind. Fan-out multiplies token usage, so the mode belongs on work that justifies the cost, and the bash commands run on his machine unsandboxed.